**How to model a work decision with Claude**

This procedure comes from lesson 19 of the Claude Academy course AI Fluency for Scientists (beta), "Use AI to model decisions, not to decide," which takes 5 minutes. The aim is to have Claude lay out a choice as a scored table, called a decision model, so that the AI does useful work while the decision stays under your control.

1. **Choose a real decision.** It should be one you face now, with two to four options, such as which instrument to buy, which method to use or which journal to submit to. Select only a decision that your own data-sharing rules allow you to discuss.

2. **Request the model.** In your course chat, send this prompt with the bracket filled in:

```
I need to decide [a decision you face in your work, and the options].

Build a decision model for this choice. Use your own judgment to pick the criteria and give each one a weight. Score every option, show me the table, and recommend one.
```

You should receive a table with one row per option and one column per criterion, along with a total score and a recommendation.

3. **Request a briefing.** Every decision model rests on assumptions, so ask for them in the same chat:

```
Prepare a short briefing to help me make this decision. Include the assumptions your model relies on, and the circumstances that, if true, would undermine those assumptions.
```

4. **Decide.** Read the table and the briefing as inputs, then make the choice yourself.